**Picking up an interrupted protocol draft**

An interrupted protocol draft does not have to begin again, because finished work is recorded in an array named `completed_steps`. That array sits in the metadata file `waypoints/intervention_metadata.json`. When the file is present, the workflow reads it and continues at the next step not yet completed; when it is absent, the run begins at Step 0. This check opens the Full Protocol mode of the clinical-trial-protocol skill, published by Anthropic in the anthropics/healthcare repository on GitHub.